**Managing emergency service locations in Zoom Phone**

An app that keeps Zoom Phone emergency service locations up to date can list them with `listLocations` (GET) and add one with `addLocation` (POST). For one existing location, `getLocation` (GET) returns its details, `updateLocation` (PATCH) changes it and `deleteLocation` (DELETE) removes it. According to the Phone reference in the partner-built Zoom plugin in anthropics/knowledge-work-plugins, the list and add calls use the first path below and the per-location calls use the second.

```
/phone/locations
/phone/locations/{locationId}
```